# Troubleshooting: keys and display after the April 2026 Claude Code releases

**Symptom: `Ctrl+U` erased the whole prompt.**
Claude Code 2.1.111 (April 16, 2026) changed this shortcut. It had deleted to the start of the line, and it began clearing the entire input buffer. The release named `Ctrl+Y` as the key that restores the cleared text.

**Symptom: the screen needs a redraw.**
In 2.1.111, `Ctrl+L` started forcing a full screen redraw. It still cleared the prompt input as well, so text typed in the prompt was removed along with the redraw.

**Symptom: `Ctrl+O` does not bring up focus view.**
Version 2.1.110 (April 15, 2026) limited `Ctrl+O` to switching between the normal transcript and the verbose one. Focus view got its own toggle, the new `/focus` command.

**Symptom: the display flickers.**
The `/tui` command and the `tui` setting arrived in 2.1.110. The following command switched to flicker-free rendering and kept the same conversation:

```
/tui fullscreen
```

**Symptom: the conversation scrolls by itself in fullscreen mode.**
The 2.1.110 release added the `autoScrollEnabled` config for disabling conversation auto-scroll in fullscreen mode.

**Symptom: the theme does not match the terminal.**
Version 2.1.111 put an "Auto (match terminal)" option in `/theme`, which matched the terminal's dark or light mode.

**Symptom: it is hard to tell which skills are large.**
The `/skills` menu gained sorting by estimated token count in 2.1.111, toggled by pressing `t`.